Which address should you give a user who has logged in to your product but hasn't yet added your connector in Claude? Build it from the directory path and your listing's slug:

```text
https://claude.ai/directory/connectors/SLUG
```

Swap `SLUG` for the slug. The result is your connector's listing URL. Put it behind a **Connect to Claude** button on your post-sign-in page, because a login to your product, including one made with the beta feature for signing in with Claude, doesn't add the connector.